**I've been assuming webhooks aren't good enough for Zoom events and that every integration should use websockets. True?**

Not according to the Zoom plugin for Claude, a partner-built plugin in Anthropic's knowledge-work-plugins repository. The decision tree in its `general` skill runbook ties the choice to latency: "Need lowest-latency events -> use websockets; otherwise webhooks are acceptable." Websockets are the recommendation only when an integration needs its events with the lowest latency, and webhooks are fine in the other cases. The runbook treats `webhooks` and `websockets` as the two options for an integration's event model, which it says to define in step 3 of its lifecycle order along with correlation IDs.